**Code review: an unbounded resume loop on Google managed**

*Context.* The change adds Resumable Messages (beta) to a Java service that calls `claude-sonnet-5-5` on Claude Models on Google Cloud (Google managed), with prompt caching on. The service sends a new request each time a turn pauses. The author's description says that cost is capped by `.maxTokens()`, which is lowered on every resuming request.

**Comment 1: this does not bound the turn.** `.maxTokens()` sets `max_tokens`, which limits one request. The same is true of `server_timeout_minutes` and of a server tool's `max_uses`, so adding those would not cap the turn either. The loop can keep sending billed requests for as long as the turn keeps pausing.

**Comment 2: track the total yourself.** Since this service resumes every pause in its own code, it should add up `usage` from each response and stop at a limit that we pick for the turn. If we later let the SDK resume automatically, the matching control is the SDK's limit on resuming requests, which we would need to set.

**Comment 3: changing the value can cost a cache write.** On the Google managed platform, a change to `max_tokens` can cause another cache write. A different order of the request's JSON fields can do the same. Unless the lower value is needed, keep it steady and keep the field order consistent. The PHP, C# and Go services should get the same check: the name is `maxTokens` in PHP and `MaxTokens` in C# and Go.

*Verdict:* changes requested.